When a community radio station's overnight playlist job finishes badly, its dashboard waits a few more seconds for an explanation to arrive and then prints "reason unknown". The developer assumed that the details would follow the ending.

In Claude Managed Agents (beta), the order is the reverse. For a session whose agent has dynamic workflows turned on, a workflow run that ends in error gets `workflow_run.error`, with the same error, before its `workflow_run.status_ended`. By the time the dashboard starts waiting, the error event has already passed on the session's stream.

The remedy is to store the `error` from `workflow_run.error` under its `workflow_run_id` when it arrives, then display it once `workflow_run.status_ended` comes for that ID. An error event whose ID is `null` means that no run was created, so it needs separate handling.